No Anthropic API key appears in the sample request that updates a vault credential on Google Cloud (Anthropic managed). The call to the beta Update a Credential endpoint, sent with `anthropic-beta: managed-agents-2026-04-01`, still has an `Authorization: Bearer` header, but the value after `Bearer` is a Google access token drawn from application default credentials. In a shell, the header is written as `Authorization: Bearer $(gcloud auth application-default print-access-token)`, so the token is the output of `gcloud auth application-default print-access-token`.